The cash-flow-snapshot skill in Anthropic's small-business plugin treats accounting ledgers as peers. Whichever of MYOB, NetSuite, QuickBooks, Xero or Zoho Books the owner has connected supplies the ledger legs of the forecast. Those legs are accounts receivable (AR) aging with due dates, accounts payable (AP) with due dates, recurring fixed costs and the cash balance. Not every ledger can supply all four: MYOB, for instance, provides only the AR and AP legs and holds no bank or cash balances.